**Worked example: moving a plugin's MCP server from HTTP to WebSocket**

Suppose a Claude Code plugin talks to a Model Context Protocol (MCP) server over HTTP and now needs real-time updates. The server types reference in the plugin-dev toolkit (anthropics/claude-plugins-official) recommends HTTP for REST API integration, stateless interactions, token-based auth and a simple request/response pattern. For real-time updates, collaborative features, critical low latency and bi-directional streaming, it recommends WebSocket, so the new need points to a migration.

The starting entry, with an example URL, looks like this:

```json
{
  "api": {
    "type": "http",
    "url": "https://api.example.com/mcp"
  }
}
```

After migration, `"type"` is `"ws"` and the URL uses `wss://`:

```json
{
  "realtime": {
    "type": "ws",
    "url": "wss://api.example.com/ws"
  }
}
```

Authentication for the new entry goes in a `headers` object, with values such as `"Authorization": "Bearer ${TOKEN}"` and `"X-Client-ID": "${CLIENT_ID}"`.

The reference names three benefits: real-time updates, lower latency and bi-directional communication. Its comparison ratings show the trade. Latency improves from medium (HTTP) to low (WebSocket), and setup goes from easy to medium.

The other documented migration, from stdio (a local process) to SSE (server-sent events), requires deploying the server and replacing `command` and `args` with `"type": "sse"` and a `url`. That move goes from the lowest latency rating to medium, and from easy setup to medium.